**Looping over every tool block to build results**

*In the Anthropic Python SDK I was about to create a result for each tool call in `response.content`, web fetch included. Right idea?*

Answer the client calls only. Blocks of type `tool_use` are requests for tools that your code runs. Blocks of type `server_tool_use` belong to tools that the Claude API runs itself, and they take no `tool_result` from you. An equality test on the type separates them:

```python
tool_results = [
    {
        "type": "tool_result",
        "tool_use_id": block.id,
        # Run your tool here; a fixed string stands in for its output.
        "content": "Linux demo-host 6.8.0-52-generic x86_64 GNU/Linux",
    }
    for block in response.content
    if block.type == "tool_use"
]
```

Each entry copies the client block's `id` into `tool_use_id` and puts your tool's output in `content`. A `web_fetch` call in the same response is skipped by the filter.